A team runs an automated code review service in which one lead agent hands files to several specialist agents. They opened a separate connection for every specialist, worried that otherwise they would miss the moment one of them needed approval to run a command.

Claude Managed Agents (beta, header `managed-agents-2026-04-01`) makes that unnecessary. In a multiagent session, each agent works in its own session thread, and the session-level stream at `/v1/sessions/{session_id}/events/stream` is the primary thread. When a subagent needs something from your client, such as permission to run a tool call or the result of a custom tool, the server cross-posts the event to the primary thread. The event's `session_thread_id` field names the thread where the request came from. The review service can watch the primary stream for these requests and read `session_thread_id` to learn which specialist is waiting.